"Manage," next to **Your memory** in **Settings > Your Claude**, shows your memory exactly how Claude sees it. In the older Settings layout, the same view is at **Settings > Memory**. These paths apply to Claude's new memory experience. You can also access your memory directly in a chat by asking Claude, "Write out your memories of me verbatim, exactly as they appear in your memory."